**`WithEvent`**

`WithEvent` is a boolean field in the request body of `ExecuteStatement`, the Amazon Redshift Data API action that submits SQL. Setting it to `true` publishes an EventBridge event when the statement finishes. The sample request in the redshift-api skill, part of Anthropic's claude-tag-plugins repository, has it set to `false`; turning it on looks like this:

```json
"WithEvent": true
```